When a genealogy service first shipped its busy research assistant on the Claude API, people asked one question and left. Now subscribers trace whole family lines in a single sitting, and census lookups from the first ten minutes have nothing to do with the branch being explored an hour later.

That shift is the signal to add context editing. For a high-volume agent, the time comes once individual conversations run long enough that early tool results become irrelevant. Context editing removes old `tool_result` blocks from the history and does not require restarting the conversation.

The trigger concerns the length of each conversation, and request volume alone is a different matter. Many short chats with stable tools call for prompt caching on the tool definitions, enabled from the start. Context editing works alongside caching, since the two solve separate parts of the problem.